Most tasks do not suffer from the tighter writing of Claude Opus 5.6, which is more concise than Claude Opus 5.5; only rarely, as in a legal review, does brevity drop needed detail. A fix exists but has a price: Anthropic measured 15–25 percent higher cost and 25–35 percent more length on legal and research tasks, in return for more complete legal work. That is why it stays out of default prompts. The fix is the full-detail system prompt text, which opens:

```text
Do not set yourself a word, page or item target.
```